Having exported his swap data to a JSON file, a finance systems administrator wants to turn it into a repricing plan. His team refers to the clearing account by its number more often than by its name.

The step he needs belongs to `tres-asc845-swap-reprice-skill` in the TRES Finance plugin for Claude Code, which runs `orchestrate_reprice.py` from its `scripts/` directory:

```bash
cd "${CLAUDE_PLUGIN_ROOT}/skills/tres-asc845-swap-reprice-skill/scripts" && \
python3 orchestrate_reprice.py \
  --input /path/to/swap_reprice_input.json \
  --account-name "Swaps Clearing Account" \
  --output /path/to/reprice_plan.json \
  --mutations-output /path/to/reprice_mutations.json
```

To filter by ERP account number, he uses `--account-value` in place of `--account-name`. When the user has requested activity filters, `--activity-tags` is added, as in `--activity-tags SWAP "STAKING LOCKUP"`. The script handles the MCP response shapes, the account filter, the preview and the mutation JSON.